**Do we repeat the certificate and token check on a tunnel that already failed it?**

*We're working through the compromise response for a Claude Enterprise MCP tunnel. It failed the check earlier, and now another step points us at the check again. My habit is to rerun everything to be thorough.*

You can skip it for that tunnel. A tunnel that failed the check, in which the engineer lists the expected certificate authorities and an Owner compares them with **Certificates** and reviews the tokens, needs no second check. More than one step in the response can send you to the check, for example when an Owner's account could also be compromised. Each time you finish it, go back to the step that sent you and carry on from there.